**Q: If one of our Linked billing client assertions gets intercepted, how long is it dangerous?**

Until it expires. A client assertion is the JWT that your identity provider issues to your back end to prove that a request to `auth.claude.com` comes from your app, and anyone who intercepts one can use it for the rest of its lifetime. That is the reason to keep the lifetime short in the Linked billing beta. The upper bound is your issuer's maximum lifetime, which is 1 hour by default. An assertion has to stay within that limit, and a shorter lifetime leaves an interceptor less time to use it.